An administrator who enables the unified HIPAA configuration for an organization is shown an acknowledgement text and agrees to it. The Compliance API activity feed (`GET /v1/compliance/activities`) can report which version of that text was agreed to. No such value is present in cases where Anthropic, not an administrator, enabled the configuration. The version label is found on the `org_hipaa_full_configuration_enabled` activity, in the optional field `acknowledgement_version_label`.